**Briefing: Shared State as a Multi-Agent Coordination Pattern**

*Based on Anthropic's post "Multi-agent coordination patterns," April 10, 2026.*

**What it is.** Shared state lets agents coordinate through a persistent store, such as a database, file system or document, that all of them can read and write directly. No central coordinator exists. Agents check the store, act on what they find and write their findings back. An initialization step typically starts the work by seeding the store with a question or dataset, and a termination condition ends it.

**Resilience.** The pattern removes the coordinator as a single point of failure. Should any one agent stop, the rest continue reading and writing. Orchestrator and message-bus systems differ: a failure of the coordinator or the router halts everything.

**Risk one: uncoordinated work.** Lacking explicit coordination, agents may repeat each other's work or pursue contradictory approaches, for instance when two agents independently investigate the same lead. System behavior comes from agent interactions instead of top-down design, so outcomes are less predictable. Duplicate work and concurrent writes have known engineering fixes: locking, versioning and partitioning.

**Risk two: reactive loops.** Anthropic calls this the harder failure mode. Agent A writes a finding, Agent B reads it and writes a follow-up, and Agent A responds to the follow-up. Tokens keep burning on work that is not converging. Because the problem is behavioral, it needs first-class termination conditions:

- a time budget
- a convergence threshold (no new findings for N cycles)
- a designated agent whose job is to decide when the store contains a sufficient answer

Systems that treat termination as an afterthought tend to cycle indefinitely or to stop arbitrarily when one agent's context fills.